Claude for Legal (anthropics/claude-for-legal) includes managed-agent cookbooks for what its README calls "the scheduled, eyes-on-the-feed workflows." Five are listed: renewal watcher, docket watcher, regulatory feed monitor, diligence grid and launch radar. The cookbooks sit in the repository next to the practice-area plugins, the MCP connectors and the named agents, and they address work that runs on a schedule.